Nothing that a website hands back should be trusted by default once Claude is reading it live, and whatever Claude does on that site may have real effects. An application has to plan for both: page content is untrusted input, and browser actions are real actions. These warnings apply to the Claude Platform browser use tool (`browser_toolset_20260801`), so go through its security considerations ahead of deployment.